**Q: Since the merchant agent has price and cost, I assumed it works out the new margin itself and writes it in the staging note. Isn't that how commerce-agents does it?**

It isn't. The pricing-promotions skill in Anthropic's anthropics/commerce-agents repository tells Claude to quote margins rather than compute them. Each margin figure has a fixed origin. `margin_pct` comes from pricing context, which `get_pricing_context` returns for a listing. `margin_before_pct`, `margin_after_pct` and `margin_impact` come from the staged change record, the record of a change held for a person's approval. Because those three figures come from that record, the skill says a staging note carries no margin claim.